**Giving Claude a new instruction or tool set mid-conversation**

A developer running claude-sonnet-5-6 on the Claude API may need a new rule or different tools while turns with thinking are retained after a compaction block (beta header `compact-2026-09-04`). Editing `system` or `tools` can invalidate that thinking, because models with preserved thinking verify it against its original conversation through the prefix check. The change can be delivered without failing that check by leaving those two parameters alone and appending it to `messages`.